On the train home, Dmitri asks Claude on his laptop to tell the session on his desktop that a dependency upgrade was reverted. The send seems to succeed, yet the desktop session shows no sign of having heard anything.

He runs `/list-agents` in Claude Code, the command that lists the sessions Claude can reach with cross-session messaging. The desktop's row shows `offline`. That status means the session's Remote Control connection has dropped, and Remote Control is the connection over which messages from other machines arrive.

Nothing was rejected. A cross-session message to an `offline` session goes through, but it arrives only after that session's machine reconnects. Dmitri's fix is to get the desktop connected again. Sessions on other machines are listed only while his own session is connected to Remote Control.